**When a Claude Code hook's terminal notification never appears**

Check the run mode first if a hook's notification or bell doesn't fire. Under `-p` or the Agent SDK, Claude Code disregards the escape sequence, because it needs an interactive session with the interface open. Next, check whether `async` or `asyncRewake` is set, as background hooks can't emit one. Using `Notification` or `StopFailure` is not the problem: those events throw away `systemMessage` and `continue`, yet the sequence still gets written. These conditions govern the `terminalSequence` JSON field.